Models overview is the Claude Platform reference for setting Claude models side by side. It compares them by capability, meaning what a model can do, and by cost. The comparison matters because the models are not alike on either measure. A developer who has finished the quickstart, whose SDK samples name a model with a constant such as `Model::CLAUDE_OPUS_5_6` in PHP, can open Models overview to see how the Claude models differ once the Messages API basics are familiar.